`thinking.block_binding`, a Claude API setting related to preserved thinking, depends on its beta header being present. If a proxy or gateway strips the `thinking-binding-controls-2026-08-01` beta from the `anthropic-beta` header but forwards the setting anyway, the request gets a 400 error. An intermediary should keep the pair together by passing the header and the setting on as the caller sent them.